`BetaMessage` is the response type of a beta Messages call in the Anthropic Java SDK, and it lives in `com.anthropic.models.beta.messages` next to the beta version of `MessageCreateParams`. A request sent with `client.beta().messages().create(...)` imports both:

```java
import com.anthropic.models.beta.messages.BetaMessage;
import com.anthropic.models.beta.messages.MessageCreateParams;
```

Non-beta Claude API requests rely on a different class with an identical simple name, `com.anthropic.models.messages.MessageCreateParams`.